**A few of our `claude-fable-5-2` requests end in a refusal and nothing else happens. Did we break something, or is that normal?**

That is the expected result when fallbacks are not enabled. A refusal fallback lets another model handle a refused request, and it is opt-in on the Claude API. Without it, a refused Claude Fable 5.2 request simply stops.

New Claude Fable 5.2 code should include the server-side `fallbacks` parameter by default. It is a beta feature: it goes on the beta messages call with the header `server-side-fallback-2026-07-01`. In the Java SDK, that means the beta `MessageCreateParams` and `client.beta().messages()`:

```java
import com.anthropic.models.beta.AnthropicBeta;
import com.anthropic.models.beta.messages.MessageCreateParams;

MessageCreateParams params = MessageCreateParams.builder()
    .model("claude-fable-5-2")
    .maxTokens(16000L)
    .fallbacksDefault()
    .addBeta(AnthropicBeta.SERVER_SIDE_FALLBACK_2026_07_01)
    .addUserMessage("Hello")
    .build();
```